Before letting her recruiters have Claude click around their desktop programs, a staffing firm's director asked a direct question: is Claude walled off from the real apps, so that a mistake stays contained?

Anthropic says it is not. Its November 20, 2026 changelog entry on the computer use beta for Claude Team and Enterprise plans states: "There's no sandbox between Claude and a member's apps, and what's on screen could lead Claude to take unintended actions." A sandbox is an isolating barrier, and here there is none. With computer use, Claude takes screenshots and works in the apps each member approves in Claude Desktop, and the content it sees on screen can steer it toward actions nobody intended.

The director can weigh that warning first, because computer use stays off until an Owner or Primary Owner turns it on.